**Same secret, same host: why does the API-created credential work and the Console one get rejected?**

*Our client posts the key as a form field.*

The defaults differ. For Claude Managed Agents vaults (beta), an `environment_variable` credential created in the Claude Console enables header injection only, while one created through the API without an `injection_location` object enables both header and body. Your form-encoded request carries the secret in the body, so with the Console credential the opaque placeholder passes through literally. The error you see is the service's own authentication error. Either enable body injection in the Console form when creating the credential, or update the existing one with:

```json
{"injection_location": {"body": true}}
```

Updates merge per field, so header injection stays as it was.